A teaching fellow is preparing orientation for incoming clinic students. One of them asks whether the table of typical filing windows in the clinic's software can simply be treated as the law.

It cannot. The table is the California plausibility-band file in Anthropic's legal-clinic plugin (Claude for Law School Clinics), and it explains how it should be read. It has one row per deadline type the clinic sees regularly. Each typical range is "a plausibility window, not a holding." The Notes column cites the governing rule so the student has somewhere to recompute against: the row for a California civil notice of appeal, for example, points to CRC 8.104.

The fellow should also pass on the file's instruction about local rules: "Always confirm." The file calls itself a plausibility check, not a substitute for the court's own rule.